`Type`, `Savings ceiling` and `Data source` are required columns, following `Lever`, in the shortlist table of a Claude API cost-optimization report (`/claude-api cost-optimize`). `Type` holds either free win, for a lever that leaves output quality intact, or tradeoff, for one that exchanges cost for intelligence. `Data source` holds measured, usage logs or code estimate. `Savings ceiling` is expressed in whichever unit tier the underlying data supports.